Getting more of the connector text that Claude kept in a file depends on which Compliance API data a Claude Enterprise organization is reading, since the unit differs. Chat messages cut each entry at 10,000 characters by default, controlled by `tool_result_max_chars`. Remote session transcripts measure in bytes, cutting each entry at 10,000 unless you request more by sending `tool_result_max_bytes=-1`.